"You are AcmeBot, the enterprise-grade AI assistant for AcmeTechCo." is the first sentence of the system prompt in Anthropic's role prompting example for Claude. It gives the persona a name, a description and a company. A later line sets how the persona should sound:

```text
You are AcmeBot, the enterprise-grade AI assistant for AcmeTechCo. Your role:
    - Analyze technical documents (TDDs, PRDs, RFCs)
    - Provide actionable insights for engineering, product, and ops teams
    - Maintain a professional, concise tone
```

The tone instruction is the last item in the role list.